Zainab keeps a table that turns Claude API failures into plain messages for her company's staff. Three cases still show raw text: an oversized photo, a failed admin call involving an API key, and a rejected change to a workspace.

The Anthropic Python SDK added error codes in these areas across two releases. Version 2.12.0 (2026-11-20) added `image_dimensions_too_large`. Version 2.15.0 (2026-11-30) added `api_key_requester_unconfirmed` to the Admin API and `user_profile_cleared` to workspace updates. With 2.15.0 or later, Zainab has all three. She can look up the `error_code` field on a caught `APIStatusError`, available since 2.5.0, in a set like this one:

```python
NEW_CODES = {
    "image_dimensions_too_large",
    "api_key_requester_unconfirmed",
    "user_profile_cleared",
}
```